**Q: My code has always read the refusal fields straight off `stop_details` in Anthropic's beta API types. A teammate says that's no longer safe. Is he right?**

He is. The release notes for version 2.24.0 of Anthropic's `ant` CLI, dated 2026-12-22, reported that `stop_details` became a union in the beta types. A union is a value that can take one of several types, so a `stop_details` value can't be assumed to describe a refusal. Check its type first, and read a refusal's fields only after that check confirms you have a refusal. The change was reported for the beta types and arrived with the support for resumption (the `resumption-2026-10-08` beta) and server timeouts.